**Q: Which line items are in the Financial Summary of the S&P Global IB/M&A tear sheet, and why so many margin rows?**

The table has eleven rows: revenue, revenue growth %, gross profit, gross margin %, EBITDA, EBITDA margin %, operating income, net income, capex, free cash flow (FCF) and FCF margin %. That list comes from the Investment Banking / M&A reference of the tear-sheet skill in S&P Global's plugin, in the GitHub repository anthropics/financial-services. According to the skill, margins and FCF conversion matter as much as absolute scale in an M&A context, because a buyer is evaluating the company's efficiency and its potential to generate cash.